**Q: Just attached our KMS key to a workspace, but the AWS audit log shows no encryption calls from Anthropic yet. Did it fail?**

Look first at what the Claude Console told you. After you click **Confirm** to attach a customer-managed encryption key (CMEK) to a Claude Platform workspace, the message **Workspace settings updated.** confirms the attachment. If you saw it, the key is attached.

The audit log is a separate signal. Anthropic's calls to the key appear in your cloud provider's audit log once the key takes effect, so check it again after that point. Keep the key in place meanwhile: an attached key can't be removed or replaced, and deleting it leaves Anthropic unable to recover the data it protects.